Estimating a sprint for a real-estate listing writer, a developer wonders whether to budget time for a screen that sends customers off to Anthropic to connect their organization. The app already gives each brokerage a user profile, the Claude Platform record that separates one end customer's traffic from everyone else's.

That screen would be built around an enrollment link, which takes an end customer to Anthropic's Verification Portal so that a program they're approved for, such as the Cyber Verification Program, can apply through the platform. The link is optional in two cases. It can be skipped if none of the platform's end customers needs an Anthropic program through the platform. It can also be skipped if creating enrollment links isn't enabled for the developer's organization. No brokerage needs a program, so the developer drops the task.